**`tools` on `anthropic_beta_agent`**

`tools` is the optional list of tool configurations available to an agent in the `anthropic_beta_agent` resource of the Anthropic Terraform provider. Each entry can use one of three optional blocks: `agent_toolset_20260401`, `custom` or `mcp_toolset`. A maximum of 256 tools is allowed across all toolsets. The configuration here uses the first of the three blocks with no further settings.

```terraform
resource "anthropic_beta_agent" "example_beta_agent" {
  model = { id = "claude-opus-5-5" }
  name  = "My First Agent"
  tools = [{ agent_toolset_20260401 = {} }]
}
```